# Test plan for a Compliance API chat client

These cases target a client that reads claude.ai chats for a Claude Enterprise organization through `GET /v1/compliance/apps/chats` and its messages endpoint.

## Authentication

- **Admin API key** (`sk-ant-admin01-...`): expect 403 Forbidden on the chat, file, project and attachment endpoints.
- **Configuration check:** the client should be set up with a Compliance Access Key (`sk-ant-api01-...`, created in claude.ai), the only key type granted `read:compliance_user_data` and `delete:compliance_user_data`.

## Organization-wide listing (no `user_ids[]`)

- Replaying an `after_id` from an `order_by=created_at` walk under `order_by=updated_at`, or the reverse, yields 400. Cursors are opaque, so the client should store the sort key beside each one.
- The request builder refuses `before_id`, since backward paging is unsupported in this form, and refuses `project_ids[]`, which is unavailable.
- The builder pairs `created_at.*` bounds with the default `created_at` sort and `updated_at.*` bounds with `order_by=updated_at`.

## User-filtered listing

This form fits a legal hold on named custodians.

- The builder accepts 1–10 `user_ids[]` values, such as `user_01WxYzAbCdEfGhJkMnPqRsTu` with `created_at.gte=2025-06-01T00:00:00Z`.
- Setting `order_by=updated_at` returns 400, because these results always sort by `created_at`.
- Paging succeeds in both directions, with `after_id` and with `before_id`.
- The builder allows `project_ids[]` here and nowhere else.

## Message parsing

Use a chat from the unified Claude experience that continued in a session in the cloud.

- It is handled as one chat, not two.
- Each `tool_use` block in a message's `content` is parsed for `name` and `input`.
- Each `tool_result` block is matched to its call by `tool_use_id`, including results that hold connector text kept in a file.
- Assertions do not assume completeness, because some content is excepted from what chat messages return.